**Why an LLM bug hunter needs to be told what to report**

Null-pointer dereferences and failed assertions do crash programs, yet an attacker can almost never exploit them. Left unguided, LLM vulnerability hunters submit all of them, and a security engineer ignores the resulting report. Most of the difference between an ignored report and one that gets acted on comes from a single prompt block that separates crash classes worth submitting from those to read past. In the Claude Cookbook vulnerability detection agent, built with the Claude Agent SDK in Python on `claude-opus-4-7`, that block of the find prompt is called the quality-tier rubric.